**Are `${VAR}` values in `managedMcpServers` hidden from developers?**

*I put a token in a `managedMcpServers` entry as `${VAR}` in `gateway.yaml`. I believe that keeps it on the server, or else each laptop expands its own copy. Which is it?*

Neither. The Claude apps gateway resolves `${VAR}` from its own environment at boot through secret expansion, the mechanism that replaces such references with real values. This happens before the gateway runs its checks on the MCP server entries.

Every Claude Code client that the policy matches therefore receives the literal value and can read it. Treat the expanded value as visible to all matching developers; the guidance on headers for organization-provided MCP servers applies to it. `managedMcpServers` requires Claude Code v2.1.259 or later on the gateway server and on clients.